**Q: I'm attached to a background session with a `/loop` waiting to fire. If I hit Ctrl+C twice to get out, the loop survives, yes?**

Yes, from Claude Code 2.1.295 onward. At the idle prompt of an attached background session, Ctrl+C now leaves a pending `/loop` wakeup untouched. Pressing it twice detaches you from the session, and the loop carries on running. If what you actually want is to end the loop, use Esc, which stops it. In short, at that idle prompt a double Ctrl+C is for leaving and Esc is for stopping the loop.